**`ANTHROPIC_IDENTITY_TOKEN_FILE` and `CLIENT_ASSERTION_FILE`**

`ANTHROPIC_IDENTITY_TOKEN_FILE` names the file from which the Anthropic SDK and CLI read the federation JWT for the Claude API. `CLIENT_ASSERTION_FILE` names the file holding the client assertion, the JWT sent to `auth.claude.com`. In Linked billing (beta), the two audiences usually differ when the federation rule leaves its audience blank, so get a JWT for each audience from your identity provider. Python code for the code exchange reads the assertion like this:

```python
import os
from pathlib import Path

assertion_file = Path(os.environ["CLIENT_ASSERTION_FILE"])
```